**House style guide: writing client tool definitions for the Claude API**

These rules apply to every entry in the top-level `tools` parameter of a Messages API request. Each entry defines a client tool, one that our code runs when the model asks for it, through a `name`, a `description` and an `input_schema`.

**Rule 1: names.** Use only letters, digits, underscores and hyphens, from 1 to 128 characters. The pattern is `^[a-zA-Z0-9_-]{1,128}$`, which excludes dots and spaces.

**Rule 2: descriptions.** Spend most of your effort here, because an extremely detailed description matters more for tool performance than any other factor. Cover the tool's purpose, the cases where it should and shouldn't be used, the meaning and effect of each parameter, and any caveats or limits. Our model is `get_stock_price`. Its description says that the ticker must belong to a publicly traded company on a major US exchange like NYSE or NASDAQ, that the output is the latest trade price in USD, that it suits questions about a stock's current or most recent price, and that it returns nothing else about the stock or company.

**Rule 3: parameters.** The `input_schema` is a JSON Schema object. Give each entry in `properties` a `type` and a `description`, use `enum` for a closed set of values, and list mandatory parameters in `required`. In `get_weather`, `required` is `["location"]`, and `unit` stays optional with `"enum": ["celsius", "fahrenheit"]`.

**Rule 4: examples.** Consider `input_examples` when a tool has optional parameters, nested objects or format-sensitive inputs. The field holds an array of sample input objects, and each must validate against `input_schema`. For `get_weather`:

```json
{
  "input_examples": [
    { "location": "San Francisco, CA" },
    { "location": "San Francisco, CA", "unit": "celsius" }
  ]
}
```

A sample with `"unit": "kelvin"` would break the `enum`.